**`transform()` in the `anthropic::json_schema` module**

`transform()`, called as `anthropic::json_schema::transform()`, is the Claude Rust SDK function that rewrites a raw JSON schema by moving constraints that the structured outputs API does not support into the field descriptions. It is applied before the request is sent. A numeric `minimum` is one such unsupported constraint. The step matters because a schema that contains unsupported features makes the Claude API return a 400 error.